`client.with_middleware()` in the Anthropic Python SDK adds middleware to a single request and leaves the client unchanged. Below, `logging_middleware` and `timing_middleware` are middleware functions that take a request and a next handler. The request shown runs both of them, while other requests made on `client` run only the logging one.

```python
client = Anthropic(middleware=[logging_middleware])

message = client.with_middleware(timing_middleware).messages.create(
    model="claude-opus-5-6",
    max_tokens=1024,
    messages=[{"role": "user", "content": "Hello, Claude"}],
)
```